**General Translation on the Claude marketplace**

General Translation is an AI localization platform for software teams. Localization here means adapting an app, its documentation and its files for other locales, the languages or regional variants that a project targets. The Claude marketplace lists a General Translation connector, an integration that lets Claude work with a user's General Translation projects directly from a conversation.

Translation through the connector comes in two forms. Claude can translate a piece of text on the spot. For files, Claude uploads the source files and queues translations into the project's locales. Once work is queued, Claude can check how far the translations have progressed and then download or review the translated files.

A second group of abilities concerns what General Translation calls context, the material that guides how translations come out. Context consists of glossaries, term translations and custom instructions, and Claude can both build it and edit it. Tools that deal with context include `create_context_group`, `assign_context_group`, `generate_project_context`, `import_context_content` and `export_context_content`.

Delivery is covered as well. General Translation has a CDN (content delivery network), and the connector lets Claude publish translations there or unpublish them. Taken together, the listing sums up the connector's range as uploading content, running translations, managing glossaries and publishing to the CDN.